Knowing how one setting passes from a Slack workspace to a channel doesn't tell you how another one will. The path is the same for all of them, from the organization's Slack defaults in claude.ai to each workspace and then to each channel, but the rule applied along that path is defined per setting. Claude Tag, Claude's teammate role in Slack, calls these inheritance rules. Check the rule for the specific setting before scripting a change with the Claude Tag API (beta, Claude Enterprise only).